A connection to Chameleon's service, guidance on using that connection, and a weekly report on a single project are the three jobs divided among the parts of one Claude plugin. The connection comes from the Chameleon Control connector, the guidance from the `control` skill, and the report from the `/project-health` command. All three ship together in Chameleon Control, the read-only plugin for Chameleon customers in the European Union.